**Keeping the original memory store untouched**

Sofia builds a research assistant in C# whose agent keeps notes in a memory store on Claude Platform. She wants to run a process over that store and inspect the result separately, and her plan so far has been to copy the contents somewhere by hand first.

The feature that takes a memory store as input is dreaming, which the Anthropic C# SDK began supporting in version 12.36.0 (2026-07-16). Version 12.41.0 (2026-08-19) added `output_behavior` to dream creation. That setting chooses between two outcomes: creating a new memory store, or updating the input store in place.

Sofia needs 12.41.0 or later, and she sets `output_behavior` to the choice that creates a new memory store. SDK versions 12.36.0 through 12.40.0 support dreaming but predate `output_behavior`.